**Web search: the caching cost of turning it on or off**

Web search is a Claude API server tool with a side effect on prompt caching. Enabling it or disabling it invalidates the system cache and the messages cache. The prompt cache is a prefix hierarchy ordered `tools` → `system` → `messages`, so toggling web search affects the second and third levels. Both directions count: removing the tool invalidates those caches just as adding it does. On models with preserved thinking, adding web search also invalidates the thinking blocks after the edit, and a request that sends those blocks back can get a 400 error.